A robotics lab runs its own Kubernetes cluster, and the address that issues pod identity tokens resolves only inside that cluster. Anthropic can't reach it or any key endpoint. The lab still wants its experiment-report generator to call the Claude API with those tokens.

The `inline` JWKS mode of Workload Identity Federation fits. You supply the issuer's public keys yourself in the issuer's `jwks` field:

```json
{ "type": "inline", "keys": [...] }
```

Fill `keys` with the array of JWK objects, meaning the `keys` array inside the JWKS document and not the wrapper object around it. Anthropic makes no outbound request, and it uses `issuer_url` only to compare with the JWT's `iss` claim.

Air-gapped environments and teams that want explicit control over key rotation are also good candidates. Keys don't refresh automatically in this mode, so update the issuer whenever signing keys rotate.